**I came across Salesflare while browsing Claude plugins and I'd never heard of it. It's one of those CRMs built for huge enterprises, right?**

No, it is aimed at smaller companies. Salesflare's listing in the Claude marketplace calls it "a simple yet powerful CRM for small and medium-sized B2B businesses," meaning companies that sell to other businesses. The listing says it helps teams track leads automatically, follow up consistently, manage visual sales pipelines, collaborate on customer relationships and reduce manual CRM admin. Those are the listing's own claims about the product. The plugin you saw is the connector that brings that CRM context into Claude.